**Why an LLM gateway must leave response IDs intact for Claude's Office add-ins**

A gateway serving Claude for Excel, PowerPoint, Word or Outlook has to forward the provider's response ID exactly as it was received. The add-in uses the `id` field of the response to tell which provider sits behind the gateway, and whether web search and code execution are available through a gateway depends on that detected provider. This pass-through requirement holds for gateways using `gateway_api_format: anthropic`.